Before letting her associates use an AI drafting tool, a supervising attorney named Priya has three worries. She might not know which citations were checked, a document might lose its privileged status by mistake, and the tool might send something out on its own.

The README of the `ai-governance-legal` plugin, part of Anthropic's claude-for-legal repository, describes a safeguard for each. Citations are tagged by source, so the reviewing lawyer can tell which ones came from a research tool and which ones still need checking. Privilege markers are applied conservatively, so that nothing waives by accident. Consequential actions, which the README names as filing, sending and executing, are gated behind explicit confirmation. Priya's associates still treat each output as a draft for attorney review, because the plugin does not produce legal conclusions.